An educator who wants to show others that they finished Claude Academy's pK–12 AI course can share a verifiable link. The link is available from the learner's own account, where the credential can also be viewed, and it arrives only once the final quiz has been passed. That credential is the completion badge for AI Fluency for pK–12 Educators.